# Code Review: Secrets in a Claude Agent SDK Deployment

A pull request adds this environment file to the container image of a self-hosted Claude Agent SDK support agent. It also adds user-token validation to the agent container.

```bash
ANTHROPIC_API_KEY=<key pasted here>
TICKETING_API_KEY=<key pasted here>
```

`TICKETING_API_KEY` is the team's own credential for an external ticketing tool that the agent calls.

**Comment 1: the Anthropic key.** The `claude` CLI subprocess that the SDK spawns does read `ANTHROPIC_API_KEY` from its environment, so the variable name is right. The value should come from the secret manager. Alternatively, set `ANTHROPIC_BASE_URL` so model calls go through a proxy that adds the key outside the container:

```bash
ANTHROPIC_BASE_URL=<your proxy URL>
```

**Comment 2: the tool key.** Please remove `TICKETING_API_KEY`. Tool credentials stay out of the agent environment. The agent issues the call, and a proxy attaches the API key once the request has left the container.

**Comment 3: token validation.** Move this check to a gateway placed in front of the agent container. The agent should see only pre-authenticated requests and should not be the component that validates user tokens.

**Comment 4: unrestricted egress.** Nothing in the change controls where the container can connect. For production, send outbound traffic through an egress proxy, an intermediary for requests leaving the container, that enforces domain allowlists, injects credentials, and logs requests. Credential injection for the ticketing tool is one of those three functions.

**Verdict:** changes requested on all four points.